**Coming from unit testing, I mock everything by habit. Should I stub all the tools when evaluating my Claude agent?**

For an eval of a Claude app, the default runs the other way. Measure real outcomes through the app's real entry point, the function, endpoint or script that turns a user input into the output that matters, whenever that's possible. Stubbing tools shifts the grading from the downstream effect to the model's tool calls and response text, so it's the fallback.

Stub only when the flow can't be run safely or reproducibly: the tools have real-world side effects such as sending emails, or they depend on live external state that has since changed. Tools outside those cases should run for real.